**Q: We host our internal tools on a remote MCP server. Do I have to write my own MCP client loop so Claude can use them from the Messages API?**

No. The Claude API has a beta feature called the MCP connector for this case. It lets Claude call tools hosted on a remote MCP server directly from a Messages API request, and Anthropic makes the MCP connection server-side. Your application doesn't open the connection to the server itself. You describe the server in the request's `mcp_servers` parameter, add an `mcp_toolset` entry to `tools` that names it, and send the call through `client.beta.messages.create(...)` with the beta flag `mcp-client-2025-11-20`. Availability depends on the platform, so confirm that yours offers the connector.